Piping input into `claude auth login` is one way a Claude Code sign-in can halt outright when the local `127.0.0.1` port for the browser's result won't open. Rerunning the command is the first step. Should it halt again, switch from the browser to a token or API key, or, in the piped case, run the command in a terminal so a code can be pasted. The error that marks this stopped sign-in reads:

```text
Couldn't start the local listener that receives the browser sign-in. Try again.
```